Nadia, a DevOps engineer, has been asked to write the exact permissions that let colleagues use the desktop Claude app with their own company AWS logins.

For AWS sign-in from Claude Desktop on 3P (Claude Desktop with a third-party inference provider) to Claude Platform on AWS, she creates a permission set in the IAM Identity Center console with the inline policy below, swapping in her own workspace ARN. The first statement allows inference and token counting on the workspace. The `sts:GetWebIdentityToken` statement is limited to two Anthropic audiences and to calls made via `aws-external-anthropic.amazonaws.com`.

```json
{
  "Version": "2012-10-17",
  "Statement": [
    {
      "Effect": "Allow",
      "Action": [
        "aws-external-anthropic:CreateInference",
        "aws-external-anthropic:CountTokens"
      ],
      "Resource": "arn:aws:aws-external-anthropic:us-west-2:123456789012:workspace/wrkspc_01AbCdEf23GhIj"
    },
    {
      "Effect": "Allow",
      "Action": "sts:TagGetWebIdentityToken",
      "Resource": "*"
    },
    {
      "Effect": "Allow",
      "Action": "sts:GetWebIdentityToken",
      "Resource": "*",
      "Condition": {
        "ForAnyValue:StringEquals": {
          "sts:IdentityTokenAudience": [
            "https://api.anthropic.com",
            "https://platform.claude.com"
          ]
        },
        "StringEquals": {
          "aws:CalledViaLast": "aws-external-anthropic.amazonaws.com"
        }
      }
    }
  ]
}
```

Nadia then assigns the permission set and its users to the AWS account holding the workspace.